**Which tool, which arguments, which call? What Claude sends your code**

To carry out a tool call requested through the Claude Messages API, an application has to learn which tool to run, what arguments to run it with, and how to label the answer. Claude supplies a tool name for the first need, a structured `input` for the second and a unique `id` for the third. After execution, the application writes that identifier into `tool_use_id` on its `tool_result` block, and it has to be the same value. All three pieces arrive together in the `tool_use` content block, available in the Python SDK as `tool_use.name`, `tool_use.input` and `tool_use.id`.